**Did Claude's memory ever reach Pro or Max?**

It did. On October 23, 2025, Anthropic announced that memory, the Claude app feature that remembers a user's projects and preferences, was rolling out to Pro and Max plan users. They get the same things as Team and Enterprise users: project-scoped memory, meaning each project has its own separate memory; full control to view and edit what Claude remembers; and Incognito chat for conversations that don't save to memory. One naming detail matters here. An editor's note on Anthropic's post "Bringing memory to Claude" says that its mentions of Max from before October 30, 2026 include what are now the Max and Ultra plans.